Choosing a helper is the coordinator's decision in a Claude Managed Agents multiagent session (beta), and it chooses from the text each roster entry offers. Useful text covers the agent's strength and the inputs it expects, for example that a reviewer finds concurrency bugs and wants the changed file paths plus the invariants that must hold. No two agents on the roster may be called the same thing. The fields that carry this text are the agent's `name` and `description`.